A people-operations director is short-handed in review season. A job posting needs checking, staff survey results are due to executives in the familiar format, and pay letters must go to hundreds of employees.

The HR sample tasks on Anthropic's Claude product overview page, shown on "Opus High," illustrate all three. Claude checks a job description against a leveling guide, marks seven changes in Word and adds an interview kit.

For the engagement survey export, Claude uses a skill, the People readout skill, so that the executive readout matches the shape of the previous wave. It reads 612 responses and 384 comments and builds five slides.

For compensation, the merit analysis comes first: Claude runs 751 eligible staff against the 3.0% pool in Excel, flags seven rows and holds four decisions. It then drafts 738 comp letters from the template.